Finance professionals reviewing expenses in Brex get related expenses grouped for them proactively, policy concerns flagged, and explanations supplied along with recommended actions. According to Anthropic's case study on Brex, these functions come together in an AI-first workbench powered by Claude, and the study lists the capability under the name intelligent expense auditing.